`CLAUDE_STREAM_FIRST_BYTE_TIMEOUT_MS` is the Claude Code environment variable for the first-byte deadline: the time, in milliseconds, allowed for the first response byte of a streaming request to arrive. It has an effect on the connections where the first-byte deadline runs. Claude Code clamps and extends the value you provide, so the deadline in force can differ from the number you set.

```bash
export CLAUDE_STREAM_FIRST_BYTE_TIMEOUT_MS="300000"
claude
```